**Q: We use Yarn 1.x on Linux, and after adding the TypeScript Agent SDK I see two Linux platform packages in node_modules, one of them ending in "musl". The install is much bigger than I expected. Is something broken, and could it start the wrong binary?**

Nothing is broken. The TypeScript Agent SDK's native Claude Code binary comes in separate Linux platform packages for the two C library (libc) variants, glibc and musl. A package manager that doesn't apply npm's `libc` field installs both, and Yarn 1.x is one that doesn't apply it. The result is an install roughly twice the size.

On Agent SDK v0.2.141 or later, the SDK still launches the correct variant when both packages are present, so the cost there is disk space. That assurance covers v0.2.141 onward, so check your version if the project is older.